Choosing who should accept terms on behalf of several linked Claude organizations comes down to admin rights. List the organizations linked in Anthropic's Verification Portal, then set aside any on Microsoft Foundry, Claude Platform on AWS, or Claude Models on Google Cloud (Anthropic managed). Someone who is an admin of every remaining organization is the person able to accept the Platform Zero Data Retention terms for the linked group.